**Q: I edited an old comment to add `/crew dismiss B3` at the bottom and nothing happened. What are the rules?**

Two rules of the pull request review crew (`pr-review-crew` in anthropics/claude-quickstarts) worked against you. An edited comment does not count, and the command has to start the comment's first line. Write a new comment that opens with `/crew dismiss B3` and gives your reason after it.

Timing matters as well: a dismissal applies only to a finding that was filed before the comment was written, so you cannot dismiss a name ahead of time. If you later post another comment for the same finding, it replaces the earlier one. Once a name such as B3 has been dismissed, the crew never assigns it to a new finding.